**Lost use of tunnels or a research preview tunnel: what an Owner sees**

After a Claude Enterprise organization loses the use of MCP tunnels, its Owners can still archive and revoke but do nothing else on the **Tunnels** page in claude.ai, and that is expected behavior. A different situation is a tunnel that dates from the research preview and needs the upgrade from research preview. You can recognize it when the tunnel's own page shows no **Connect tokens** section.